Showing people the features offered in their region, preventing abuse, and checking that usage follows Anthropic's terms are the reasons Anthropic infers an approximate location for consumer users on plans like Claude Free, Pro and Max. The inference is made at the country/region level, from the IP address together with other signals. It is known as mandatory collection for platform security and anti-abuse, and no toggle disables it.